**I'm new to this eval and just loaded the desk_agent tasks. There are lots of fields in each one. Which can my loop look at, and which should the model see?**

In desk_agent, the eval behind the Claude Cookbooks latency cookbook, `load_items("final")` gives you each task as a dict. Your loop may read six fields: `id`, `type`, `level`, `cluster`, `claim_id` and `user_turn`. Of those, the model receives only `user_turn`. Leave `key` and anything beginning with `_` alone, since those belong to the tools and graders. If you resample results, do it by `cluster`: pre-screen tasks at the same repair shop share a cluster, and each of the other tasks forms a cluster of its own.